**Is there something short I can watch on whether AI answers can be trusted? I don't have time for a whole course.**

Yes. Claude Academy has a tutorial called "Can you trust what AI tells you?", and it is a video that runs 5 minutes. Its subject is how much trust to place in the answers an AI gives you. In those 5 minutes it moves the question away from a plain yes or no, names hallucination and sycophancy as the two ways that answers go wrong, and shows how to set your own level of scrutiny. The tutorial also points to "How AI works" for anyone who wants to learn more afterward.